Before a quarterly review, a customer success lead at an online learning business wonders which accounts might not renew and how many free trials turn into paying plans. He would like to ask in ordinary sentences. The Chargebee plugin for Claude is aimed at questions like his. According to its listing in the Claude marketplace, users can ask billing questions in natural language and get answers immediately. The listing names five example topics: renewal risk, payment failure patterns, credit note gaps, LTV (lifetime value) by billing cadence, and trial conversion. His two questions fall under the first and last of these. The answers draw on live Chargebee subscription, invoice, customer and payment data, which the plugin connects to Claude.